`ant apply` is the CLI command that syncs version-controlled definition files for Claude Managed Agents, and it is the recommended way to define agents and environments. With this approach the CLI owns the control plane, which means creating and updating those resources. Application code, such as a service written with the Anthropic Go SDK, owns the data plane: it runs sessions using the stored agent ID. Creating agents in code remains available for cases that require programmatic provisioning.